Running a Pinterest account involves work beyond writing individual Pins, such as organizing boards and sections, planning a content calendar, and checking analytics and trends. A Claude plugin covers each of these tasks and adds a visual workspace in the chat, on top of Pin creation itself. That plugin appears in the Claude marketplace as MakeBox for Pinterest.